Does a finished batch mean that every prompt got an answer? Not with the Claude Message Batches API. Once `ProcessingStatus` reads `"ended"` in the Anthropic C# SDK, some requests may hold a message while others errored, expired or were canceled. The outcome is recorded per request, so C# code examines every streamed item separately instead of trusting the batch status:

```csharp
if (item.Result.TryPickErrored(out var failed))
{
    Console.WriteLine($"{item.CustomID}: {failed.Error.Error.Type.Raw()}");
}
```

That check is one of the `TryPick...` methods on `item.Result`; the others are `TryPickSucceeded`, `TryPickCanceled` and `TryPickExpired`.